**Investigating without past post-mortems**

Spotting that an incident resembles an earlier one requires access to the record of what happened before. The SRE / Incident Response Agent breakout in Anthropic's `agent-sdk-workshop` suggests cutting off that access and seeing whether the pattern from the mock Feb 14 incident goes unnoticed. The way to do so is to leave out the component named `knowledge`, without which the agent cannot check past post-mortems.